A trial budget planner knows that some participants will leave before the final visit and asks how many extra people to enroll. Anthropic's clinical-trial-protocol skill answers with a dropout adjustment in protocol Section 9.2, applied per arm. The protocol shows the formula:

```
Adjusted N = N / (1 - dropout rate)
Adjusted N per arm = [n_per_arm] / (1 - [dropout]) = [adjusted_n_per_arm]
Total enrollment: [adjusted_n_total]
```

The expected dropout rate comes from the sample size calculation, is typically 15%, and is supported by citing similar trials that show dropout rates. With 85 participants calculated per arm and a 15% rate, 85 / (1 − 0.15) gives 100 per arm. The stated rationale is to account for participants lost to follow-up, withdrawals and missing data.